Plugin authors who want scored results for a Claude Code plugin, and who need those results to be reproducible, gained a dedicated command on September 11, 2026. Claude Code 2.1.269 introduced a way to run the plugin's eval suite against Claude Code itself and receive the outcome in two forms, JSON and an HTML report. That command is `claude plugin eval`, and `claude plugin eval --help` explains how to use it.